Developability, section 6 of the dossier template in Anthropic's binder-gauntlet skill, is a per-design table plus prose on recurring flags. It covers exposed liabilities (with interface membership), pI, net charge, largest ± charge patches, hydrophobic patch and SAP-like maxima for interface vs free surface, aggregation-prone windows, protease-exposed sites, stability/designability proxies, a free terminus recommendation, host/A280/gene-synthesis notes, interface His, intended format and PK implication, and epitope density if computed. Designs are compared to reference proteins where these are available, and pass/fail language is not used without a sourced threshold.